A finance team wants a ready-made helper in Claude that looks things up online and summarizes what it finds. Their Claude Enterprise admin, Ingrid, left web search switched off for the whole organization, and the team reports that the helper is missing.

The helper is a skill, a folder of instructions, scripts, and resources that packages a workflow. In Claude Enterprise a skill runs only when the capability it needs is on. Some skills run code, some search the web, and some read files. When a capability that a skill depends on is off organization-wide, the skill isn't available at all, which explains the missing research summarizer. Ingrid should check both toggles together whenever she enables a capability: the capability itself and the skills her teams rely on that need it.